**Three ways an automatically resumed turn can end early**

When the Claude SDK resumes Resumable Messages (beta) turns automatically, a call can come back before Claude is finished. The turn may hit the limit you set, it may have no resumption token, or a resuming request may fail. A failed request yields its error with no token, which leaves starting the turn over as the way forward. In the other two cases the turn is returned in its current state, so allow for empty `content` and look for any incomplete block in `incomplete_content`.